**The `poll-started` and `poll-ended` events**

`poll-started` and `poll-ended` are the two events through which the Zoom Meeting Web SDK signals webinar polls. The Meeting SDK webinars reference in the partner-built Zoom plugin (anthropics/knowledge-work-plugins) handles both with `client.on(...)`, where `client` is the embedded SDK client. The payload of `poll-started` carries the poll in `payload.poll`, which the example logs and passes to a `displayPoll` function. The `poll-ended` handler logs that the poll is over.

```javascript
client.on('poll-started', (payload) => {
  console.log('Poll started:', payload.poll);
  displayPoll(payload.poll);
});

client.on('poll-ended', (payload) => {
  console.log('Poll ended');
});
```